**Getting a PHP array out of a schema-constrained Claude response**

When a PHP request to the Claude API supplies a raw JSON schema through structured outputs, the conforming JSON arrives as a string inside a text block of the message's content. Turning it into usable data takes two steps: pick out that block, failing with an exception if it is missing, and parse the string. The Claude PHP SDK represents the block as `\Anthropic\Messages\TextBlock`, which `array_find()` can search for, and `json_decode(..., associative: true)` yields the associative array.

```php
// $message is the value returned by $client->messages->create()
$textBlock = array_find($message->content, static fn ($block): bool => $block instanceof \Anthropic\Messages\TextBlock)
    ?? throw new \RuntimeException('Expected a text block in the response.');
$contact = json_decode($textBlock->text, associative: true);
var_dump($contact);
```